# How to require approval for `git push` in Claude Code's Code Mode

Code Mode is an experimental Claude Code feature, off by default, in which Claude writes JavaScript that makes its tool calls. In auto and `bypassPermissions` modes, that code can run from start to finish with no permission prompt, apart from some calls such as the actions no mode auto-approves. An `ask` rule makes a specific command prompt you in those two modes.

**1. Save the rule** in `~/.claude/settings.json`:

```json
{
  "permissions": {
    "ask": ["Bash(git push *)"]
  }
}
```

It covers commands that start with `git push`. You are prompted for the forms of the command that the rule matches.

**2. Test it.** Open a repository that has no remote, start a new session in auto mode, and ask Claude to run `git push origin main`. A prompt for that command appears.

**3. Choose your answer deliberately.** When the prompt comes from running code and isn't labeled as coming from a subagent, the kind of refusal matters:

- **No** with no comment, or `Esc`, halts the code. Edits and other changes from calls that had already finished are not undone.
- **No** with a comment refuses the push only, and the code can proceed with its other calls.

**4. Update any shell hook.** If a `PreToolUse` hook also allows or blocks shell commands, make it examine every part of a command the way Bash rules do. A push in a folder named `app` can reach the hook as `cd 'app' && git push`.